Last cycle, Mei sent review packets from an exported roster that was weeks old. Two employees were listed under former managers, and a self-review deadline passed unnoticed.

In Claude Cowork, she can let Claude work directly with her systems by adding a connector for each tool she wants Claude to use. She controls the permissions and access. For administering a review cycle, three are suggested:

- **Gusto** pulls the roster, reporting lines and review-cycle dates, so the packet is built for the right people.
- **Asana**, which is optional, reads the review-cycle tasks and deadlines, so nothing slips between self-review and calibration.
- **Google Drive** is also suggested.

Gusto addresses Mei's wrong-manager problem, and Asana addresses the missed deadline. She selects Connect for each tool she chooses.